**Q: I've customized Claude Code a lot on my laptop. When I start a cloud session, does it copy my setup over?**

No. A Claude Code cloud session (available on Pro, Max, Ultra, and Team plans, and for Enterprise users whose seat includes Claude Code) begins from a fresh clone of your repository. It doesn't receive a copy of your laptop's home directory or its configuration files. What the session finds is what the clone contains, so the way to make your own Claude Code configuration available there is to commit it to the repo. Some committed items still come with conditions: in an Anthropic-hosted environment, for example, `allow` rules in the repo's `.claude/settings.json` don't apply even after you commit them.